**The sample presentation prompt for Claude**

Anthropic's sample prompt for document creation asks Claude for a presentation and names the design qualities wanted:

```text
Create a professional presentation on [topic]. Include thoughtful design elements,
visual hierarchy, and engaging animations where appropriate.
```

Replace `[topic]` with the subject. The prompt targets Claude's latest models, a group that includes Claude 4.6 and later models and Claude Haiku 4.5. They build presentations, animations and visual documents with strong instruction following, and their first attempt is usually usable. Spelling out design elements, hierarchy and animation is the recommended way to get the best results.